**What does the `output-300k-2026-03-24` header do, and which Claude models honor it?**

*Found it in a colleague's batch script. Can I add it to my regular calls?*

It is a beta header that raises the output ceiling to 300k tokens, and it applies on the Message Batches API. Synchronous Messages API calls keep their own limit, which is 128K tokens for Claude Haiku 5.5.

These models support up to 300k output tokens in batches with the header:

- **Haiku:** Claude Haiku 5.5
- **Sonnet:** Claude Sonnet 5.5, Claude Sonnet 5, Claude Sonnet 4.6
- **Opus:** Claude Opus 5.5, Claude Opus 5, Claude Opus 4.8, Claude Opus 4.7, Claude Opus 4.6

A job that needs more than 128K tokens from Claude Haiku 5.5 therefore has to run as a batch with `output-300k-2026-03-24` set.